Tidying up, a developer wants to rename one awkward setting in the Anthropic Terraform provider and turn another from a list into a set. She asks whether files that users already wrote would still be accepted.

REVIEW.md in anthropics/terraform-provider-anthropic files both edits under the breaking class "the configuration is no longer valid". That class includes:

- a resource type, data source, argument or attribute removed or renamed rather than deprecated;
- optional made required, or a required one added;
- a type or shape changed: string to number, list to set, one object to a list, attribute `x = {}` to block `x {}`;
- a value newly required to be known at plan time;
- a referenced computed or data source attribute removed, retyped or made unreadable.

For the rename, the wording points to her alternative: REVIEW.md treats a deprecation that keeps the behaviour as not breaking.